Text appears where a picture was returned, and nothing reports a failure: this is the expected outcome in one specific Microsoft Foundry setup. It happens when Claude runs on a deployment with the Hosted on Azure option (an Anthropic-operated service on Azure infrastructure) and a tool result carries an image. Error handling has nothing to catch, since the substitution is silent. The content affected is images from MCP tools.